**Created minus ended: open runs after a reconnect**

Three dynamic workflow runs were created in a session and two have ended, so one is open. A Claude Managed Agents (beta) client that has just reconnected does this subtraction itself, since the API offers no endpoint for listing runs. The raw material is the session's event list, narrowed to the events that begin and finish runs. To get it, the client lists events with `types[]` set to `workflow_run.created` and `workflow_run.status_ended`.